To send "Hello, world" to `claude-opus-5-5` from a shell, build a JSON body such as this one:

```json
{"max_tokens": 1024, "messages": [{"content": "Hello, world", "role": "user"}], "model": "claude-opus-5-5", "stream": false, "system": [{"text": "Today's date is 2024-06-01.", "type": "text"}], "thinking": {"type": "adaptive"}}
```

Pass it to curl with `-d`, add `--max-time 600`, and set the headers `Content-Type: application/json`, `anthropic-version: 2026-10-21` and `Authorization: Bearer $ANTHROPIC_API_KEY`. The destination is `https://api.anthropic.com/v1/messages`, the create-a-message endpoint of the Claude Messages API.